Gains of 2.3 and 3.3 points separated the lowest setting from the highest on 44 fully graded research tasks, for Claude Fable 5.1 (95% interval 1.3 to 3.3) and pre-release Claude Fable 5.2 (1.7 to 4.9) respectively. The intermediate step told a different story. It was worth 1.9 points to Fable 5.1 (0.6 to 3.1), while Fable 5.2's 0.6 points came with an interval from -0.6 to 1.8 that includes zero. The setting being varied was effort (`low`, `medium`, `high`), in Anthropic's November 3, 2026 DeepResearch Bench II measurement.